**Q: On Monday we kept a prompt edit because our Claude app's eval went up a point. On Wednesday we reverted a similar edit because it went down a point. Were those real decisions?**

That depends on the eval's noise floor, the amount the score moves between runs when nothing has changed. If each edit's true effect is smaller than that floor, keeping or reverting it came down largely to chance. In eval hill-climbing (change something, rerun a fixed eval, keep or revert), the floor decides which changes deserve a round, so spend rounds only on effects the eval can see. To make smaller effects visible, lower the floor by running more reps (repeated runs of each case) or by adding more cases.